**How does Claude "see" a desktop application?**

*Total beginner here, sorry if this is obvious. I'd love an agent that works in a drawing program on a desktop. How would Claude even know what's on the screen, let alone click on it?*

That job belongs to the computer use tool. Claude receives screenshots of the desktop, which is how it sees the program, and it acts by using the mouse and keyboard.

You can run this tool through the computer toolset class, available in beta in Anthropic's Python and TypeScript SDKs. The desktop is yours to supply, along with a driver, the code that operates it. Daytona and E2B both publish drivers for the computer toolset. If your task lived on webpages instead of a desktop, the browser use tool and the browser toolset class would be the match.